**How long can my MCP tool descriptions and server instructions get before Claude Code chops them?**

Two default limits apply to text from an MCP (Model Context Protocol) server. Server instructions are cut at 4,096 characters, and so is the description of any tool that loads upfront. A tool that Claude loads through tool search, the feature that defers tool definitions until they're needed, gets 16,384 characters for its description.

Whatever falls past the cut never reaches Claude. Write concisely and place the critical details near the beginning. These numbers are defaults: `CLAUDE_CODE_MAX_MCP_DESCRIPTION_LENGTH` (Claude Code v2.1.280 or later) replaces both limits with one number for the servers in a session. Before v2.1.296, the shorter limit was 2,048 characters.